To test error handling in a library-catalog chatbot's admin tooling, a developer deliberately sends `POST /v1/organizations/invites` with an API key and expects a 403 with `api_key_sensitive_actions_disabled`. The invite goes through, although no admin remembers changing anything.

Inviting someone is a sensitive action in the Admin API, and by default no API key in a Claude Console organization can perform one. The exception is a setting named **Allow API keys to perform sensitive actions**, and in some organizations Anthropic turned it on to keep existing scripts working. That can explain the successful invite.

The team can check the setting at https://platform.claude.com/settings/security. While it is on, someone who finds a leaked key can perform sensitive actions too. It should be switched off once nothing relies on it, with the tooling sending an access token that has the `org:admin` scope.